# Code review: an agent loop ported to Claude Sonnet 5.6

This loop ran on Claude Sonnet 5.5 with thinking off and now calls `claude-sonnet-5-6` through the Messages API with adaptive thinking. It is shown as pseudocode.

```text
1  system prompt = base prompt + current time
2  response = send(system prompt, tools, history)
3  show(first block of response, as text)
4  show(progress update between tool calls)
5  drop empty thinking blocks from response
6  append response to history; repeat
```

**Line 1: rebuilding the system prompt each turn.** When a thinking block is sent back, the Claude API verifies that the system prompt, tools, and messages preceding it are unchanged. A timestamp that changes every turn alters the system prompt. On Claude Sonnet 5.6, a failed check produces a "bound to a different conversation" 400 error by default, although Claude Sonnet 5.5 might accept the identical request. Keep the prompt fixed for the conversation.

**Line 2: tools and limits.** The tools must stay stable for the same reason, and a change in an MCP server's tool list can trip the check. If the migration alters tools, roll that out in new conversations. Revisit `max_tokens` here as well (`maxTokens` in Java and PHP, `MaxTokens` in C# and Go), because thinking counts toward it on Claude Sonnet 5.6.

**Line 3: assuming text comes first.** Claude Sonnet 5.6 can begin a response with `thinking` blocks. This line would then mishandle the response, and the API would report no error. Find the text rather than relying on position.

**Line 4: progress display.** The progress updates that Claude Sonnet 5.6 produces between tool calls come back empty by default, so this line has nothing to show.

**Line 5: pruning.** Omitting an empty thinking block from the history can fail the conversation check. Delete this line.